**Live token counter in my UI: `+=` or `=`?**

*I show a running token count beside a streamed Claude reply and update it whenever a `message_delta` event comes in from the Messages API. Should each update add to the displayed number or replace it?*

Replace it. The token counts in the `usage` field of a `message_delta` event are cumulative, so each one is already a total so far rather than an increment for that event.

The difference matters because a single stream may include more than one `message_delta`. With `+=`, a second event would count the earlier tokens again. Assign the newest `usage` values over the previous ones, and the last `message_delta` leaves you with the latest totals.